QuickBooks Payroll stands on equal footing with Gusto in the payroll-prep skill of Anthropic's Small Business plugin, which says it is "not a lesser path." From it Claude pulls the employee roster, pay type and rate with its frequency, employment status, paid time off (PTO) policy balances, the pay schedule and frequency, and the last completed run. The run detail carries per-employee gross pay, hours and where those hours came from, so a timesheet-sourced entry can be told apart from a manual one.